**Seven cents of a twenty-one-cent session: one measured advisor call**

A $0.21 session with $0.07 spent on advice shows what one mid-turn consultation cost in a single recorded Managed Agents (beta) run. The session totals were 15,553 tokens in and 8,491 out, and those figures already contained the advisor's 603 in and 2,468 out. The advisor thread, which is the thread opened when the working model consulted the stronger model, listed `claude-opus-5`. These numbers came from the refunds API design run in the Claude Cookbook advisor example of July 23, 2026.